A shell script at a language-flashcard company exports brand-new Access Transparency events and verifies the file right away. Now and then the step hangs briefly and ends with a code that is neither 0 nor 1.

The step is `axt-verify events FILE`, part of Anthropic's verifier for the transparency log (beta), and the code is exit status `3`. An event in the file was pending: its index lay beyond the latest published checkpoint, the signed statement covering the log's entries. Unlike `axt-verify run`, this command has no later run to settle the matter, so it waits up to a minute for a covering checkpoint. When none arrives, it reports the event as not yet covered. Run it again later.

If the same event is reported as not yet covered on two runs at least a day apart, treat it as a verification failure and escalate it as for exit status `1`.